A tunnel from another workspace, or one without an active CA certificate, will not be offered while you set up a Claude Managed Agents session in the Claude Console. If your MCP tunnel (research preview on Claude Platform) is absent, check the workspace picker in the sidebar and the tunnel's certificates. Tunnels that pass both checks come first in the list. Look for them in the Create session dialog box under **MCP servers**, on an **MCP server** card, in the **Select a server** dropdown.